**Q: Claude drew my campaign's gift pyramid, and I'm nervous about the $100K to $250K level. How do I dig into just that one?**

Click it. In the interactive gift pyramid that Claude draws in the Claude app, clicking any tier compares the number of qualified prospects that tier requires against a typical pipeline for an organization of your size. Claude names the gap between the two and describes the two or three ways campaigns usually close it. You can also ask in words: "Focus on the $100K to $250K tier. How many qualified prospects do I realistically need, how many does a typical org my size have at that level, and what do campaigns usually do when the gap is that big?"